For SEO (search engine optimization) and AI search work on one website or on many, the Claude marketplace lists a plugin dedicated to that job. The same plugin is described as serving both the single-site case and the multi-site case. It is called Seo Pop, and its page sits at claude.com/marketplace/plugins/seo-pop.